The format checks in `validate.sql`, the claims validation script of the fraud-detection skill in Anthropic's anthropics/healthcare repository, apply a regular expression to each of two columns:

```sql
billing_npi ~ '^\d{10}$'
hcpcs ~ '^[A-Z0-9]{5}$'
```

Under the first pattern, `billing_npi` must consist of exactly ten digits. Under the second, `hcpcs` must be exactly five characters, each an uppercase letter or a digit. Claude reports any failures after running the script.